**Glossary: five terms in Claude's code execution tool**

**Tool entry.** The object placed in a request's `tools` list to let Claude run commands in a sandboxed container: `{"type": "code_execution_20250825", "name": "code_execution"}`. No other parameters are required.

**Sub-tool.** One of two capabilities Claude receives automatically from that single entry. `bash_code_execution` runs shell commands. `text_editor_code_execution` views, creates and edits files, which is also how Claude writes code.

**Call block.** A `server_tool_use` block recording what Claude ran. Its `id` begins with `srvtoolu_`, its `name` is the sub-tool, and its `input` holds the arguments, for example `{"command": "ls -la | head -5"}`.

**Result block.** The answer to a call. Shell commands yield `bash_code_execution_tool_result`, and file operations yield `text_editor_code_execution_tool_result`. Either way, `tool_use_id` repeats the call's `id`. The inner object of a shell result looks like this:

```json
{
  "type": "bash_code_execution_result",
  "stdout": "total 24\n...",
  "stderr": "",
  "return_code": 0,
  "content": []
}
```

Printed output lands in `stdout`, error messages land in `stderr`, and a `return_code` of 0 means success. The `content` list is empty here because the command captured no files.

**`$OUTPUT_DIR`.** A new, empty directory handed to each `bash_code_execution` call. Once the command completes, files sitting at the top level of that directory are captured, and each becomes a `file_id` entry in `content` that the Files API can download. Files in a subfolder of `$OUTPUT_DIR`, or elsewhere in the container, produce no entry. The next Bash call starts with its own empty directory.